A consultant planning a client's quarterly controls testing wants to know which documents she can expect from a session with Claude, so that she can schedule the remaining work.

Step 7, Output, of the `sox-testing` skill lists them. The skill, in the finance plugin of Anthropic's knowledge-work-plugins repository, tells Claude to provide six items:

1. A control matrix for the selected area.
2. Sample selections with methodology documentation.
3. Testing workpaper templates with pre-populated test steps.
4. A results documentation template.
5. A deficiency evaluation framework, if exceptions are identified.
6. Suggested remediation actions for any noted deficiencies.

The last two depend on what testing finds. The plugin installs with these commands:

```bash
claude plugin marketplace add anthropics/knowledge-work-plugins
claude plugin install finance@knowledge-work-plugins
```

She should allow time for review by qualified financial professionals before the SOX workpapers are used in audit documentation.